`removeMember` is the Zoom Phone API operation that takes one member out of a monitoring group. It is a DELETE request whose path ends in `{memberExtensionId}`, so the member is identified by extension ID. It differs from the similarly named `removeMembers`, a DELETE on `/monitor_members` with no ID after it, which removes all monitors or monitored members from the group.

```
DELETE /phone/monitoring_groups/{monitoringGroupId}/monitor_members/{memberExtensionId}   # removeMember
DELETE /phone/monitoring_groups/{monitoringGroupId}/monitor_members                       # removeMembers
```